**Q: For a given project, I'd like to see what's been uploaded to it and who it's been shared with. Where does the Claude Compliance API expose those two things?**

Each has its own endpoint beneath the project's path:

```
GET /v1/compliance/apps/projects/{project_id}/attachments
GET /v1/compliance/apps/projects/{project_id}/collaborators
```

The attachments endpoint lists the files and documents attached to the project. The collaborators endpoint covers more than individual people: it lists the users, the groups and the organization-wide grants on the project. In both requests, replace `{project_id}` with the project's identifier. If all you need is a number, the project's details already include `attachments_count`, the number of attachments that the project contains.